**New to Claude Code. I got `Not published: that file is on a network share` during an artifact publish. Do I have to fix something?**

Only if you need that particular file published. The message is addressed to Claude as much as to you: its second sentence, `Publish a file from this session's folders instead.`, tells Claude to use a file in the session's own folders, so you can often leave it alone.

When that exact file matters, copy it off the share into a folder on a local disk, then ask Claude to publish it again. Claude Code refused the original because its path names a network host, and it did not read the file.